Step two of replacing a Claude Admin API key has two parts: change your program so that it uses the new key, and check that its API calls succeed. The program sends the key in the `Authorization` header as `Bearer <credential>`, or in the `x-api-key` header, so the new secret goes wherever that value is set. This step follows creating the key and precedes deleting the old one, for Console and Enterprise Admin API keys alike.